**Why later turns keep returning `"refusal"`**

An application tells Claude Opus 5.6 that a safety classifier stopped its earlier reply, sends the next turn, and may see `stop_reason: "refusal"` a second time. The original refused request is still part of the conversation, and further refusals remain possible while it is there. That risk lasts until the application resets the conversation's context. For the refused request itself, another option is to retry it on a different model, which is known as a fallback.